A freelancer is wiring Claude into a podcast transcript cleaner, and the tool has a field asking for a key. A colleague told her to make a "Developer API key," but she can't find a page with that name in the Claude Console.

The Console uses a shorter label. It calls a Developer API key simply an "API key" and lists these keys on its **API keys** page, so that page shows what her colleague meant. A Developer API key is a secret sent with each request to the APIs that call Claude, such as Messages, and it is the method intended for a tool that asks for a key.

Developer API keys come in several types, including personal keys and service account keys. A service account is a named identity in an organization that isn't a person.